Outside roughly 8am–6pm local time, the channel's most recently active person is raised only if they were active within the last hour, while during the workday no such limit applies. That person and the current oncall get a single attempt, made when an alert fires unattended and Claude's agent connectors miss the data it needs. Silence does not stall the work, which continues read-only on the alert's payload and reachable tools. Apart from the urgent-group and needs-a-decision exceptions, no further @-mentions are allowed. These rules belong to the claude-tag-oncall plugin for @Claude Tag in Slack.